The access-request response template in the dsar-response skill, from the privacy-legal plugin of Anthropic's claude-for-legal repository, is the substantive letter answering a Data Subject Access Request (DSAR). Its table lists the categories of personal data held:

```markdown
| Category | Source | Purpose | Retained until |
|---|---|---|---|
| [Account info: name, email] | You, at signup | Account management | Account deletion |
```

The letter attaches the data with a secure delivery note, such as a password-protected archive or a secure link with expiry, names the third-party processors, and tells the requester about other rights such as deletion, correction or portability.